**Cost breakdown in the sample Claude Code report: what's shown?**

Spending is split by token type. In the cost analysis of the sample Claude Code Productivity Report, found in the anthropics/claude-code-monitoring-guide repository, total input tokens and total output tokens each appear with a dollar cost, followed by the total cost and the cost per issue. The sample values are 3,245,670 input tokens ($32.46), 2,156,780 output tokens ($70.99), a total cost of $103.45 and a cost per issue of $2.46. A pie chart titled "Token Usage Distribution" shows the input and output token counts. The amounts are sample data for the one-week report, not real spending.